A developer is keeping an inventory of the add-ons his small team uses with Claude, and for each one he records the exact names of the tools it supplies. Next on his list is the one a colleague uses to find local help with home jobs.

That entry is Taskrabbit Booking Assistance, the Taskrabbit MCP connector on the Claude marketplace, which lets Claude check service availability and pricing in the user's location. It provides three tools:

```
check_service_availability
generate_deep_link
list_supported_services
```

He copies the three identifiers as written. For the description column, he notes what the connector does as a whole: when a service is available, Claude asks scoping questions about the user's needs, surfaces local pricing and connects the user with a booking link.